Reading a session is an example of a Claude API call whose result, from a cloud sandbox with `limited` networking, depends on who owns the key. In Claude Managed Agents (beta), the call is not affected when the key comes from the organization that runs the session, and it fails when the key comes from another Claude organization. This difference is not a reason to replace another organization's key with one from the session's organization; affected calls should be moved out of the sandbox.